**Making a Claude Tag Bundle usable across a Slack workspace**

For a Claude Tag Bundle (a set of grants such as Plugins, repositories and credentials) to be usable in every channel of a Slack workspace, attach it to the workspace itself. That attachment covers the workspace along with all of its channels. A single Slack channel is the other kind of destination a Bundle accepts. Both are handled by one endpoint of the beta Claude Tag API, Attach Bundle.

```http
POST /v1/organizations/claude_tag/bundles/{bundle_id}/targets
```